The `server_tool_use` block records the activity of a server tool, one whose code Anthropic runs, in a Claude API response. These blocks show what ran and what came back. When a turn calls only server tools, the server-side loop has run the operation and fed its output to the model before the application receives the response. The exception is a loop that stops before it completes, and the most frequent reason for that is a pause.